**Code review: shared prompt for a repository-cleanup agent on Claude Fable 5.1 and Claude Fable 5.2**

The agent makes long runs of tool calls, and users have said that they cannot tell what it is doing. The prompt under review was written for an earlier model:

```text
Work silently and save all commentary for the end.
Do not congratulate yourself on finished steps.
DO NOT use ordered lists or unordered lists. Avoid bold and italics.
```

**Line 1: remove.** Claude Fable 5.1 tends to write few progress updates during long tool-calling turns, and this line holds them back further. On that model, delete such instructions and then request updates explicitly. Claude Fable 5.2 sometimes writes few updates in long tool runs as well, so ask it for regular ones.

**Missing: an opening line.** Claude Fable 5.2 might make its first tool call without saying what it is about to do. Ask for a line up front.

**Line 2: probably redundant.** Compared with earlier models, Claude's latest models give fact-based progress reports instead of self-celebratory ones, and they sound slightly more fluent, more colloquial and less machine-like. Individual models, including Claude Opus 5, Claude Fable 5.1 and Claude Fable 5.2, differ from the general communication defaults, so check each model's prompting guide before deleting the line.

**Line 3: too strict for Claude Fable 5.1.** That model already formats sparingly, so drop the rule or use a shorter one. If this prompt is ever reused on Claude Sonnet 5.6, which follows formatting instructions very closely, remove the rule against lists wherever lists are wanted.

Suggested replacement, in our own wording:

```text
Before your first tool call, say in one line what you are about to do.
During long runs of tool calls, give the user regular progress updates.
```